**Getting the actual files of a plugin version**

*I'm new to administering Claude Enterprise. I can see a plugin version's metadata over the API, but I want to read the files inside it. Is that possible, and what format do they come in?*

It is. In the Plugins API, which is available to Claude Enterprise organizations, add `/content` to the version's path:

```
GET /v1/organizations/plugins/{plugin_id}/versions/{version}/content
```

The response body is the `.zip` archive stored for that version, sent with `Content-Type: application/zip`, so save it as a binary file instead of parsing it as JSON. A read scope is enough: use an Enterprise Admin API key that carries `read:plugins`. Put a real version ID, the kind that begins with `pluginver_`, in the `{version}` slot.